Two Claude Platform APIs have "Analytics" in their names and are easy to confuse in SDK code. They differ in audience. The Usage and Cost Analytics API is open to both Console and Claude Enterprise organizations, whereas the Claude Enterprise Analytics API is for Claude Enterprise organizations. The overlap comes from a common accessor, `.analytics` under `client.beta.organization`, where `.analytics.usage` and `.analytics.cost` identify the usage and cost API.